`client.messages.stream(...)` is the streaming helper in the Anthropic Python SDK. Used as a context manager, it provides accumulation, SDK-specific events, the accumulated text and the final message. In the async pattern below, `text_stream` yields the text and `get_final_message()` returns the complete message.

```python
import asyncio
from anthropic import AsyncAnthropic

client = AsyncAnthropic()


async def main() -> None:
    async with client.messages.stream(
        max_tokens=1024,
        messages=[{"role": "user", "content": "Say hello there!"}],
        model="claude-opus-5-6",
    ) as stream:
        async for text in stream.text_stream:
            print(text, end="", flush=True)
        print()

        message = await stream.get_final_message()
        print(message.to_json())


asyncio.run(main())
```